**Decision Guide: Does the Salesflare Plugin for Claude Suit a Team?**

*Does the team use Salesflare?* The Salesflare plugin, listed in the Claude marketplace, connects Claude to a user's Salesflare CRM (customer relationship management system). It works with the sales data kept in that CRM.

*What kind of business is Salesflare for?* The marketplace listing presents it as a simple yet powerful CRM for small and medium-sized B2B (business-to-business) companies. By the listing's account, Salesflare helps teams reduce manual CRM admin, manage visual sales pipelines, track leads automatically, collaborate on customer relationships and follow up consistently.

*Is switching between tools the problem?* The plugin is meant to let people find, summarize and update sales data from Claude without moving to another tool.

*Does the team need to change records, or only read them?* The connector handles both. For new records it offers `create_account`, `create_contact`, `create_opportunity` and `create_task`. For existing records it offers `update_account`, `update_contact`, `update_opportunity` and `update_task`, so accounts, contacts, opportunities and tasks can each be added and later revised.

*Who decides what can be read or written?* Access follows the connected Salesflare user. The connector reads and writes CRM data according to that user's permissions, so a team should consider which Salesflare user is connected when judging what the connector will be able to see and change.